**One combined list of open issues is simpler for the estimator, right?**

Not according to the `customer-inquiry-intake` skill in Anthropic's Claude for Manufacturing plugin, which warns against merging the two kinds of open issue. Missing fields, which nobody stated, need a question sent to the customer. Ambiguous fields, where two sources disagree, need a decision that usually falls to the estimator. If both land in one list, the estimator has to re-sort it before doing anything with it, and the skill's registers reference calls that re-sorting "the work you were trying to remove." The skill therefore keeps a missing register and an ambiguous register, so the estimator receives the items already separated by what each one needs.